**Connecting the MCP Inspector to one server without a file**

Inspecting a single MCP (Model Context Protocol) server does not require a catalog or config file. For a stdio server, write its command as positional arguments: `mcp-inspector node build/index.js`. For a server reachable by URL, give the address and transport: `mcp-inspector --server-url https://api.example.com/mcp --transport http`. A server named either way is called an ad-hoc target, and it does not combine with `--catalog` or `--config`.